Text alerts from an irrigation-monitoring agent keep failing authentication. The SMS provider expects its key in a JSON body field, and the developer also regrets naming the variable `KEY1`.

The two fixes differ in Claude Managed Agents. On an environment-variable credential in a vault, `injection_location` controls which parts of an outbound request the secret is substituted into. Credentials created in the Console, like this one, are header-only by default, so the body carried the literal placeholder. The setting is updatable, so she can `POST` the existing credential with:

```json
{"injection_location": {"body": true}}
```

Fields merge individually on update, which leaves `header` unchanged, and a running session picks up the change on its next operation. An update that would disable both locations returns 400.

The name is the `secret_name`, which is immutable. Renaming `KEY1` means archiving the credential and creating a new one.